Halfway through the month, the marketing coordinator of a language school notices that some campaigns are spending quickly while others barely move. The director agreed to a fixed monthly amount, and the coordinator needs to know whether the total will end above or below it.

The `ad-budget-pacing` skill answers this question. It is part of Google Ads and Meta Ads Skills by PaidSync.ai, a plugin in the Claude marketplace. According to the listing, the skill projects where ad spend lands by month end against an agreed budget, and it proposes budget moves. Its input is month-to-date daily spend exports, meaning files that show each day's spending so far this month, from Google Ads, Microsoft, Meta or LinkedIn. The coordinator supplies those exports and the agreed figure. The listing says the plugin's skills ask for approval before any change.